A warehouse operations team deleted its Slack channel and recreated it under the same name. Since then, Claude can't reach the inventory API from that channel, and the company's OAuth server logs a rejected subject.

The platform engineer had set up the Claude Tag authorization server connection the recommended way: where the use case allows, the server accepts only the full subjects of the organization's own agents. An agent is Claude's identity in one Slack channel, and its ID ends the token's `sub` claim. That ID changes when a channel is deleted and recreated. It can also change when a channel is shared with another workspace in an Enterprise Grid or stops being shared.

The fix is to update the list. The engineer copies the channel's full subject from its **Advanced** tab, checks that it starts with the organization's **Subject prefix**, and then adds it.